**I gave Anthropic's service account the Encrypter/Decrypter role on my key. Anything else to grant?**

Yes, one more role. For customer-managed encryption keys (CMEK) in Claude, the service account `anthropic-cmek-client-us@gcp-anthropic-cmek-clients.iam.gserviceaccount.com` needs both of these on the Google Cloud KMS key:

- Cloud KMS CryptoKey Encrypter/Decrypter (`roles/cloudkms.cryptoKeyEncrypterDecrypter`)
- Cloud KMS Viewer (`roles/cloudkms.viewer`)

In the Google Cloud console's **Grant access** dialog, click **Add another role** to include Cloud KMS Viewer, then click **Save**.

Check the scope as well. The grant belongs on the key itself, so confirm that **Resource** shows the key and not the key ring or the project.